**When file-configured MCP servers get the longer first-turn wait**

Passing a stdio, HTTP, or SSE server in code through `options.mcpServers` also affects Model Context Protocol (MCP) servers defined elsewhere. In the Claude Agent SDK, it makes the first turn wait longer for servers supplied by plugins or by settings files like `.mcp.json`, which would otherwise get 2 seconds at most. Servers with a cached tool list and the server providing the `permissionPromptToolName` tool fall under separate rules. For the rest, the limit in this situation is `MCP_TIMEOUT`.